**Design note: storing Claude API environment records (beta)**

An internal tool that creates environments through the Claude API's beta endpoint `POST /v1/environments` and keeps a record of them can be designed around four properties of the API.

*One record shape covers both kinds of environment.* The call returns a `BetaEnvironment` object, a unified resource used for cloud environments and self-hosted environments. A single table can therefore hold `id` (in the form `env_...`), `name`, `description`, `metadata`, `config` and `scope`. The `type` field carries no distinguishing information, as its value is always `"environment"`; the `type` inside `config` is what separates `"cloud"` from `"self_hosted"`.

*Some fields can be null or missing.* `description` comes back as null when it was never set, and `scope` is optional in the response. Of the three RFC 3339 timestamps, `created_at` and `updated_at` are always strings, while `archived_at` is null until the environment has been archived. Testing `archived_at` for null tells the tool which environments are unarchived.

*Input limits can be checked before sending.* The form should accept a `name` of at least 1 and at most 256 characters, and an optional `description` no longer than 1024 characters. Any labels the tool wants to attach go in `metadata`, an optional map of string key-value pairs supplied by the user.

*Leaving a field out of an update does not clear it.* In request params, the fields of a `cloud` config default to null, and so do the fields of its `limited` network policy. When an environment is updated, an omitted field keeps the value it already had. An edit that concerns only `packages` can omit `networking` and the existing network policy stays as it was, and the reverse holds as well.